Drawing brand marks without a generative media model is the approach claimed by one plugin in the Claude marketplace. The claim comes from the plugin's own listing, which describes vector symbols and wordmarks made from a user's brand name and palette and kept in a MegaScenes library. That plugin is Logo Generator.